**Failing closed feels safer to me. Shouldn't my Inference hooks server throw an error when the top-level `type` is something it was never built for?**

An error doesn't deny anything. In Inference hooks (Claude Enterprise only), an error status from your AI security server is a webhook failure, and sustained failures trip the circuit breaker that stops enforcement. A frame of an unrecognized event type still needs a verdict, so respond with HTTP 200 and allow it:

```json
{
  "action": "allow"
}
```

This default has a consequence for uploads. A server that allows unknown frames will allow every file until you add rules for the file frame, so update it before an Owner turns on **Check files**.